**Counting tokens before and after compaction in Python**

*How do I see the compacted size and the original size? Python SDK.*

With threshold compaction (beta), the Claude API feature that summarizes older context at a token trigger, call the beta token counter with the same header and edit that your message requests use:

```python
client = anthropic.Anthropic()
messages = [{"role": "user", "content": "Help me build a website"}]
count_response = client.beta.messages.count_tokens(
    betas=["compact-2026-01-12"],
    model="claude-opus-5-6",
    messages=messages,
    context_management={"edits": [{"type": "compact_20260112"}]},
)

print(f"Current tokens: {count_response.input_tokens}")
print(f"Original tokens: {count_response.context_management.original_input_tokens}")
```

Two fields answer the question. `input_tokens` holds the current count, after any `compaction` blocks (the summaries from earlier requests) in `messages` have been applied. The original count sits one level down, at `context_management.original_input_tokens`. The call applies existing summaries only and writes no new one.